In the Claude Compliance API, `platform_vault_updated` marks an update to a vault's settings on the API platform. A vault is a workspace-scoped store of credentials that agents use to access external tools, and `vault_id` says which vault changed. The optional `updated_fields` array holds only the names of the settings in the update. Their values are not recorded.

```json
{
  "type": "platform_vault_updated",
  "vault_id": "vlt_01HX...",
  "updated_fields": ["display_name", "metadata"]
}
```